**Q: I'm new to health data, so forgive me if this is basic. Would I be looking at identifiable records of individual people if I used the PopHIVE plugin in Claude?**

No. The Claude marketplace listing for PopHIVE states: "All data is public, aggregate, and de-identified." Aggregate means that the figures describe groups and not single people, and de-identified means that identifying details have been removed. PopHIVE provides harmonized US public health surveillance data from the Yale School of Public Health, and the questions it handles concern patterns across US states and counties, such as flu activity, diabetes prevalence or childhood vaccination coverage.